**Q: I've shipped a few AI products, and my sense is that quality evaluation gets shortchanged. Does the team behind Ask Aya see the same thing among nonprofits?**

They do. Anthropic asked Laura Liibbe, senior director of product at the National Domestic Workers Alliance (NDWA), what nonprofits deploying AI underestimate. NDWA built Ask Aya, a Claude-based support tool for nannies, house cleaners, and home care workers. Liibbe said there is a great deal of work in making a platform verifiably trustworthy, and she singled out evaluation: "Evaluating your AI platform's quality is so important. It can feel like an afterthought, and it needs to be central."